After restricting his TypeScript study-notes agent to three tools, Andre was puzzled to find a read-only shell command and an `Agent` call in the log. His Claude Agent SDK options listed neither.

`allowedTools` with `permissionMode: "dontAsk"` denies calls that would prompt. Calls that need no approval in `default` mode never prompt, so they run whether or not they are listed. These include read-only Bash commands, tools like `Agent` that don't ask before running, and file reads inside the working directories.

To hide a built-in tool from Claude entirely, Andre adds its bare name to `disallowedTools`:

```typescript
const options = {
  allowedTools: ["Read", "Glob", "Grep"],
  disallowedTools: ["Bash", "Agent"],
  permissionMode: "dontAsk" as const
};
```

A bare name there removes the tool's definition from the request.